Subagents in Claude Code are isolated Claude instances that take side tasks out of the main session. Anthropic's April 2026 guide to them explains the need: long sessions accumulate weight, because every file read, every tangent explored and every half-finished thought stays in the context window. That buildup slows responses and drives up token costs. A subagent has a context window of its own, so a side task such as finding a shared date-formatting util need not add noise to the main conversation.